A plant whose floor plan exists as a DWG or other CAD file has to export it as a PDF or image before the plan can be turned into a machine schematic, and Claude is instructed to ask for that export. A plant whose drawing covers several floors meets a second limit: one floor per layout, set up one floor at a time, with support for the main floor only. Both limits belong to the floor view in the daily-production-report skill of Anthropic's Claude for Manufacturing plugin.